A tool call in a self-hosted managed-agents session can be cancelled by an interrupt or by the 325 s limit, so tool handlers written with Anthropic's Go SDK need to respect the `ctx` they receive. Execution is serial unless configured otherwise, with a single call in progress at any moment. To let separate session threads have calls in flight together, write tools that tolerate concurrent invocation and pass a larger number, or a negative one for no cap, as `MaxConcurrentCalls`.